Sofia, a site reliability engineer, already uses `gcloud` every day. She is scripting a smoke test that sends a message to an agent conversation through Google and wonders what credential belongs in the request.

On Google Cloud (Anthropic managed), the curl example for the beta Claude Managed Agents Send Events endpoint uses a Google access token in place of an Anthropic API key. The token is printed by `gcloud` inside the `Authorization` header:

```bash
curl https://claude.googleapis.com/v1/projects/$ANTHROPIC_GOOGLE_CLOUD_PROJECT/locations/global/workspaces/$ANTHROPIC_GOOGLE_CLOUD_WORKSPACE_ID/invoke/v1/sessions/$SESSION_ID/events \
    -H 'Content-Type: application/json' \
    -H 'anthropic-version: 2026-10-21' \
    -H 'anthropic-beta: managed-agents-2026-04-01' \
    -H "Authorization: Bearer $(gcloud auth application-default print-access-token)" \
    -d '{"events": [{"content": [{"text": "Where is my order #1234?", "type": "text"}], "type": "user.message"}]}'
```

The header has the same `Bearer` form as the Claude API example, but its value comes from `gcloud auth application-default print-access-token` rather than `$ANTHROPIC_API_KEY`.